**`actor.email_address` and `resource_details.parent`**

`actor.email_address` and `resource_details.parent` are always `null` in a leaf, the entry for one event in the Access Transparency transparency log (beta, Claude Compliance API). Their parent objects have exact key sets: `type` and `email_address` for `actor`; `type`, `id`, and `parent` for `resource_details`. With both objects served, the leaf values look like this:

```json
{"email_address":null,"type":"anthropic_actor"}
```

```json
{"id":"msg_01HXAMPLE12345678","parent":null,"type":"message"}
```

An object that the served event omits or gives as `null` becomes a plain `null`, never an object of `null` fields. Many access events carry no `resource_details`.